**Q: In Agent Skills, what is a "skill," concretely? A single file?**

It is a folder, not a lone file. In Agent Skills, the open standard that gives agents specialized knowledge and workflows, a skill is a folder with a SKILL.md file that teaches an agent a task. The folder also holds any scripts or reference material that the agent needs, so those supporting files are part of the skill along with SKILL.md. Anthropic gave this definition in its Oct 22, 2026 announcement that it had donated the standard to the Agentic AI Foundation under the Linux Foundation.